A CI pipeline can stay green while quietly running fewer tests than before. One way this happens is a skip-filter change that matches too broadly and excludes tests that should still execute. Anthropic's On-Call Kit uses this scenario in a made-up incident thread: an engineer deliberately breaks a test, sees the pull request pass anyway, and a teammate confirms that the number of executed tests fell. Reverting the over-matching skip-filter change brings the executed-test count back. That fictional test fixture in anthropics/oncall-kit is INC-2005.